A marketing agency's hiring tool should give new account managers access to the agency's Claude Enterprise (claude.ai) organization once an offer is signed. Occasionally a candidate backs out, and the pending access has to be pulled back. A coordinator does all this manually and tracks responses in a notebook.

The Admin API invite endpoints cover the full cycle. `POST /v1/organizations/invites` invites a person, which sends an invitation email. To follow progress, the tool calls `GET /v1/organizations/invites` for the list or `GET /v1/organizations/invites/{invite_id}` for one invitation's status. When a candidate withdraws, `DELETE /v1/organizations/invites/{invite_id}` withdraws the invite, which applies before it is accepted.

Someone who has accepted is already a member, and members are removed with `DELETE /v1/organizations/users/{user_id}`. The tool's Enterprise Admin API key needs `read:members` for the `GET` calls and `write:members` for `POST` and `DELETE`.